MCP tools in Claude Managed Agents are the capabilities that connected MCP servers expose. The agent gets them through the `mcp_toolset` tool type, and access is granted one server at a time via that toolset. Anthropic's orchestration layer runs these tools. That separates them from custom tools, where the developer's application handles each call and sends the result back itself.